Two numbers have to be on the table before effort is lowered or a cheaper model is adopted on a Claude API workload: the money saved and the quality lost, as measured. The project's owner weighs both and either accepts the change explicitly or leaves it unapplied. This treatment is reserved for tradeoff levers, the group that also includes budgets and multi-model architectures, because they exchange cost for intelligence and must never reduce accuracy silently.